**What goes in and what comes out?**

*Contextual retrieval with Claude: what do I send per request, and what do I get back?*

Each request covers one chunk and contains two things: the text of that chunk and the original source document it was cut from. Claude reads both and replies with a short snippet of text that places the chunk within the document. For a chunk from a report, the snippet might read: "This section is from a larger report about a cross-discipline group. It includes mention of INC-2023-04-011, which is also mentioned in the Cybersecurity Analysis section." You repeat this for every chunk in the document. If the document is too large for a single prompt, you send a reduced set of context in place of the whole text.